`--profile` and `--rates` are optional flags of `pulse_compute.py`, the morning-plant-pulse engine in the Claude for Manufacturing plugin. `--profile` accepts any file holding the `## Plant context` block: the `profile_path` returned by `plant_setup.py find`, or, for an older profile, the memory file or a `plant-context.md` in the drop. Without a profile, the engine assumes the time zone and day start and lists them in `context.assumptions`. `--rates` names the `## Plant rates` file at `rates_path`, and its downtime cost per hour wins over a value left in an older profile.

```
python3 -I ../scripts/pulse_compute.py --exports exports --out pulse-output \
  --profile <profile_path> --rates <rates_path>
```